**`updated_at`, `updatedAt`, `UpdatedAt`: one Claude Tag channel field**

`updated_at` on a Slack channel in the Claude Tag API (beta, Claude Enterprise organizations only) is named `updatedAt` in Java and PHP and `UpdatedAt` in C# and Go. Setting changes from three places advance it: the API itself, claude.ai and Slack. A change that appears in no response can advance it too. A later value is therefore a cue to fetch the channel again, and it falls short of proving that any setting differs.